**Most of my context is stale test logs sitting in `tool_result` blocks. Should I loop over the history and delete those turns?**

Use context editing for that job. It's the Claude API feature to reach for when the goal is clearing old tool results rather than condensing the whole conversation.

The loop you describe cuts older turns in your own code. On models with preserved thinking, including Claude Opus 5.5 and Claude Haiku 5.5, such a cut makes the thinking in the remaining turns invalid. You would then have to remove that thinking or send `"drop_block"`, and repeat the step after each later cut. Replacing those turns with a summary from your own code has the same consequence. When old tool output is the thing taking up room, context editing is the fit.